A travel-itinerary planner runs on the Claude API, and its developer asks a subagent to "look at the failures and suggest something." The suggestion edits a file he wanted untouched and doubles latency.

In eval hill-climbing, that subagent is the analyzer: it reads train cases (the readable split) and proposes the next change. Its prompt should supply the current artifact, the train-split rows of `results.jsonl` with each case's full `grade` dict, the matching transcripts, the target metric and its direction, guardrail metrics, the off-limits list and the noise floor (chance score variation). It also forbids referencing test cases. Key lines to fill in:

```
This round's target is `<metric>` (`<higher|lower>` is better);
`<guardrail metrics>` must not regress.
The off-limits list is: `<...>`.
The noise floor on `<metric>` is about `<±X>`
Do not reference test cases.
```

Latency as a guardrail and the file as off-limits address both complaints.